"Scope Selection" is the part of the Zoom plugin's authentication guide (Anthropic's knowledge-work-plugins repository) that advises how many Zoom OAuth scopes, the permissions an app requests, to ask for. Its rule is to request only the scopes the app needs. Two reasons support it: more scopes create more user friction, and fewer scopes give a better chance of approval. The guide also recommends adding scopes incrementally as the app's features grow.